For lessons on parallelizing Claude Code, automated debugging or enhancements with Model Context Protocol (MCP) servers, Claude Academy has a module that starts by showing Claude Code in action. Two further lessons there address Computer Use and how it works, and the closing one is about the qualities of agents. This is the Agents module of the course "Claude with Amazon Bedrock".